On the 5.5 Claude models, advice from the advisor tool is encrypted, and the only reader is the executor, the model on the request that asked for it. Application code has one job with it: hand the block back without modification. Anthropic's Building blocks workshop demo `04_advisor.py`, in which Haiku 5.5 consults Opus 5.5, tells participants to watch for this block, which is named `advisor_redacted_result`.